**The handler `Map` in the Zoom plugin's `ZoomWebSocketClient`**

`ZoomWebSocketClient`, the example class in the Zoom plugin's WebSocket connection reference (anthropics/knowledge-work-plugins), keeps its event handlers in a `Map` named `handlers`. Calling `client.on(eventName, handler)` stores a function under an event name. Each incoming message is parsed as JSON, looked up by `event.event`, and its `event.payload` goes to the matching handler. A message with no registered handler is ignored.

```javascript
on(event, handler) {
  this.handlers.set(event, handler);
}
```

```javascript
this.ws.on('message', (data) => {
  const event = JSON.parse(data);
  const handler = this.handlers.get(event.event);
  if (handler) {
    handler(event.payload);
  }
});
```